Spend going up while each result also gets more expensive is a sign of saturation: the advertising channel is running out of audience. Concluding "It's working, spend more" in that situation is described as "the most expensive wrong call in paid ads." Both the diagnosis and that judgment come from Anthropic's Small Business plugin, where the ad-manager skill lists recommending more spend on a saturating channel among the mistakes that waste an owner's budget.